Certificates, proxy config, cloudflared and a sample server that can be verified are the four parts of the Docker Compose quickstart for an Anthropic MCP tunnel, a route by which Claude reaches a private MCP server. One command drives the quickstart through all four of them:

```
/create-docker-mcp-tunnel
```

The Claude marketplace plugin that supplies this command is MCP Tunnels.